**Q: My dispatcher maps tool names to functions in a lookup table. With strict tools, could Claude hand me a name I never defined?**

With strict tool use on the Claude API (`strict: true` in the tool definition), the `name` in a `tool_use` block is always valid when the stop reason is `tool_use`. Valid means one of two things: the name belongs to a tool provided in the request, or it belongs to a server tool. Check the stop reason before dispatching, because the guarantee is tied to it. One side effect is worth planning for. If a call names a client tool that isn't in the request, a model later than Claude 5.5 can return fewer tool calls than you expect, with no error. In rare cases the response stops with `schema_enforcement_failed`, and you should discard it without running its calls.